**Annotated listing: interrogating one PDF with the Claude Files API in Python**

The Files API lets a program store a document with Anthropic and cite it in Messages API requests by its `file_id`. That arrangement fits any job that has a batch of questions about a single document. The listing below needs the Anthropic Python SDK 0.124.0 or later and no beta header, since the Files API is out of beta. The API is not offered on Amazon Bedrock or Google Vertex AI.

```python
import anthropic

client = anthropic.Anthropic()

uploaded = client.files.upload(                                   # A
    file=("contract.pdf", open("contract.pdf", "rb"), "application/pdf"),
)

questions = ["Who are the parties?", "When does the agreement renew?"]

for question in questions:                                        # B
    response = client.messages.create(
        model="claude-opus-5-6",
        max_tokens=16000,
        messages=[{
            "role": "user",
            "content": [
                {"type": "text", "text": question},
                {"type": "document",
                 "source": {"type": "file", "file_id": uploaded.id}},
            ],
        }],
    )
    text = next((b.text for b in response.content if b.type == "text"), "")  # C
    print(question, "->", text)

client.files.delete(uploaded.id)                                  # D
```

**A.** The upload sits above the loop, so `contract.pdf` is sent exactly one time however long `questions` grows.

**B.** Every pass makes its own request with one user message. That message pairs the current question with a `document` block, and the block carries the same `uploaded.id` each time. Uploading is free, but the document's content is billed as input tokens when it is used in messages.

**C.** `response.content` is a list of blocks. The generator keeps only those whose `type` is `"text"`, and `next` takes the first. The second argument, `""`, is what comes back when no text block is present, so the line does not raise.

**D.** Files stay stored until they are deleted or reach an optional expiry. This upload set no expiry, so the script removes it as its last step.